**Which tool version do I declare for computer use with `claude-opus-5-6`?**

Declare the `computer_toolset_20260801` toolset. Claude Opus 5.6 requires it for computer use, and a Messages API request that declares an earlier tool version can return a 400 error. Depending on your starting point, the work may go beyond swapping an identifier. For code migrating from Claude Opus 5, 4.8, 4.7, 4.6, 4.5 or 4.1, or from Claude Sonnet 5, the toolset also changes your agent loop. In those cases, plan to update the loop as well as the tool declaration before you send traffic to Claude Opus 5.6.